**Protected files in the Zoom Windows Meeting SDK**

The protected files of the Zoom Windows Meeting SDK are eight files that must not be re-signed. The partner-built Zoom plugin's troubleshooting guide (anthropics/knowledge-work-plugins, for SDK v6.7.2.26830) names them:

- `CptControl.exe`
- `CptHost.exe`
- `CptInstall.exe`
- `CptService.exe`
- `CptShare.dll`
- `zzhost.dll`
- `zzplugin.dll`
- `aomhost64.exe`

Re-signing them, or adding a new signature to them, causes error code `105035` when the SDK runs.